A regional brewery's developer regenerated the root for Claude's access to the keg-inventory tools and signed it with SHA-256. The certificate for the server came from a different, older build job that nobody updated, and its signature uses a weaker hash.

Fixing the root covered only half of the rule. An MCP tunnel in Claude Enterprise requires a signature of SHA-256 or stronger in two places when you bring your own certificates. One is the certificate authority (CA) certificate. The other is the server certificate, whenever you issue that certificate yourself.

The developer should update the older job to sign with SHA-256 or a stronger hash, issue the server certificate again, and inspect the signature algorithm on both certificates. A successful CA upload doesn't prove that all the requirements are met.